A coding assistant on `claude-opus-5-5` is deep into a session when the application decides that all further code should include type hints. Rewriting the top-level `system` field would change the start of the prompt and invalidate the cached conversation. Sending the rule as a user turn would make it ordinary user text. The Claude Messages API offers a third route on supported models: append a `{"role": "system"}` message where the rule begins. The earlier prefix is still read from cache, and the rule is applied as a system instruction. This feature is called mid-conversation system messages.